Choosing a genome such as `mm10`, `BDGP6`, `GRCh37` or `GRCh38` is done with the `--genome` parameter, for which no default value exists. Picking an aligner differs: leaving it unset gives `star_salmon`, and `hisat2` or `star_rsem` can be requested through `--aligner`. Both settings belong to nf-core/rnaseq 3.22.2, as described in the nextflow-development skill of Anthropic's Bio-Research plugin. This command keeps the default aligner and selects `mm10`:

```bash
nextflow run nf-core/rnaseq -r 3.22.2 -profile docker \
    --input samplesheet.csv --outdir results --genome mm10
```